The `ads-creative-review` skill is for use when creative performance is the primary task. It ships in Ads Reporting & Optimization, the Claude marketplace plugin made by Automations.app. The skill tells Claude to compare variants that are comparable on six points: audiences, objectives, bidding, placements, dates and traffic.